**Message-history patterns in `prefix_diff.py --scan`**

For conversation history, `prefix_diff.py --scan` flags slicing of the messages array, tool results trimmed after the fact, reminder tags stripped with a regex, thinking blocks filtered out, round trips through the app's own message model, media caps and URL re-signing. These are ways a harness may change messages that the Claude API has already received, which preserved thinking models (Claude Fable 5.1 and Opus 5.5+ among them) check. Every hit is a regex lead to read and confirm with the pair diff or the API's response.